**Q: My Windows app only does JWT auth with the Zoom Meeting SDK, so I figure my auth listener just needs `onAuthenticationReturn`. Can I leave the rest out?**

No. All 6 `IAuthServiceEvent` methods are required, and the `AuthServiceEventListener` template in the Zoom plugin's Windows Meeting SDK guide declares each one with `override`. The sixth, `onNotificationServiceStatus`, is Windows-only and is wrapped in `#if defined(WIN32)` / `#endif` in both the .h and .cpp files. Methods you don't use can have empty bodies.

```cpp
void onAuthenticationReturn(AuthResult ret) override;
void onLoginReturnWithReason(LOGINSTATUS ret, IAccountInfo* info, LoginFailReason reason) override;
void onLogout() override;
void onZoomIdentityExpired() override;
void onZoomAuthIdentityExpired() override;
#if defined(WIN32)
void onNotificationServiceStatus(SDKNotificationServiceStatus status, SDKNotificationServiceError error) override;
#endif
```